**Drops caused by a changed history or a different model**

If the conversation ahead of a thinking block has changed since the block was created, the beta Messages API can remove it, and the remaining consecutive thinking blocks of that turn go with it. Every one of those `thinking_dropped` entries carries `prefix_binding_mismatch`. A separate cause is authorship: a block from a model whose reasoning is off limits to the requested model is dropped with `model_binding_mismatch`. Both appear in `input_transformations` when the `thinking-binding-controls-2026-08-01` beta header is sent.

```json
{"type": "thinking_dropped", "path": "messages.3.content.0", "reason": "model_binding_mismatch"}
```